**Q: I'm curious about the reasoning here. Claude.ai used to look for OAuth metadata under my MCP server's path when the server didn't publish resource metadata, and now it apparently doesn't. What prompted that?**

A: The draft announcement in the anthropics/claude-ai-mcp repository ties the removal to a specification update. Claude.ai dropped the path-aware authorization server metadata fallback as part of its adoption of the 2025-11-25 Model Context Protocol (MCP) specification.

The fallback applied to servers without Protected Resource Metadata (PRM) and tried a URL such as `/.well-known/oauth-authorization-server/v1/mcp`. The draft classifies the change as a deprecation with an effective date of January 8, 2026. It directs affected server owners to the authorization part of that same 2025-11-25 specification for the standard OAuth discovery flow.